A chess-analysis site never specified how hard the model should work on a position; it accepted whatever the API did by default. The site is moving its Messages API calls from Claude Opus 4.8 to Claude Opus 5.6, and the developer assumes that unspecified settings behave the same on both.

The effort level is one setting where they don't. Claude Opus 5.6 defaults to `medium` effort. That default is lower than the one on Claude Opus 5, 4.8 and 4.7, and lower than on Claude Sonnet 5 and 5.5. A request that names no effort level therefore runs at a lower one after the switch. The developer should test analyses at `medium` and choose an effort level deliberately if the site needs something else. Code coming from Claude Sonnet 5.6 sees no such shift, since Claude Sonnet 5.6 also defaults to `medium`.